An engineer at a market-research firm wants to add standing guidance partway through an agent's session, such as "the client now only cares about Europe." Several Claude models are in use around her product, and she has begun writing a check that every one of them can accept such guidance.

That check is broader than needed. In Claude Managed Agents (beta, header `managed-agents-2026-04-01`), mid-session guidance is sent as a `system.message` event, which appends system-level context for this turn and later ones. Model support for the event is checked against the agent's primary model only.

So she looks at one model. If the agent's primary model is Claude Opus 4.8 or later, Claude Sonnet 5.5 or later, Claude Haiku 5.5, or Claude Fable or Claude Mythos at version 5, 5.1 or 5.2, the event is supported. If the primary model is Claude Sonnet 5, it is not.